A data engineer has a `marketplace.json` file, listing plugins and where each comes from, that works fine in Claude Code. One entry pulls its plugin from npm. She wants to reuse the file for her company's GitHub-synced organization marketplace on a Claude Team or Enterprise plan, and that entry will not carry over. GitHub-synced marketplaces accept a narrower set of source types than Claude Code does. The `github`, `url`, and `git-subdir` types are supported, while `npm`, `archive`, and `command` are not. The simplest choice, fully supported, is a relative path to a plugin folder inside the marketplace repository. She moves the plugin's files into the repo and changes its entry to:

```json
"source": "./plugins/my-plugin"
```